**Deleting a Plugin in a Claude Enterprise organization**

An administrator of a Claude Enterprise organization can delete a Plugin in claude.ai, and the Claude API offers the same action to scripts through the Plugins API. The Delete Plugin endpoint is `DELETE /v1/organizations/plugins/{plugin_id}`. Its result is identical to the administrator's action in claude.ai: the Plugin is removed permanently, together with every version that it holds.

The endpoint reaches Plugins of both kinds of owner. A Plugin may belong to the organization as a whole or to an individual member, and a member's Plugin can still be deleted after that person has left the organization. The side effects depend on the owner. If the organization owned the Plugin, its installation settings are deleted along with it. If a member owned it, the shares of that Plugin are withdrawn and the member no longer has it.

This reach calls for care in automation. A pipeline that publishes Plugins may come across ones that it never created, and that fact alone is no reason to delete them. A member or an administrator might have added such a Plugin in claude.ai, and the deletion cannot be undone.

Access to the Plugins API, this endpoint included, is limited to Claude Enterprise organizations. Claude Platform (Claude Console) organizations cannot use it, and neither can organizations that have HIPAA readiness enabled.